Onboarding a trading partner, setting up EDI profiles and file definitions, following X12/EDIFACT flow patterns and monitoring transactions are all parts of building an electronic data interchange (EDI) integration in Celigo B2B Manager. For users working on these tasks with Claude, the Celigo plugin in the Claude marketplace groups them under a single skill, which is called building-b2b.